**Did you remember IPv6 and DNS?**

Blocking private IPv4 ranges is only part of locking down a container where Claude browses. Link-local and private ranges must be closed in IPv6 as well, and the link-local block has to cover `169.254.169.254`, the cloud metadata address. DNS should reach just the container's resolver. Other outbound traffic is limited to hosts the task needs; for IP-matching rules, look up those hostnames at container start. Together these make up the egress policy for the browser toolset, in beta in the Python and TypeScript SDKs.